**Auto mode as a layer against prompt injection**

Claude Code's auto mode classifier adds a layer of defense against prompt injection, the class of attack that tries to force an agent to deviate from the user's instructions. Two checks apply when auto mode is running. Probes scan tool results for potentially malicious instructions, and auto mode checks that actions are aligned with user intent. Anthropic describes the combination as a defense-in-depth approach, and it tested auto mode against an unguarded model to illustrate the effect.